Taking an action, supplying a template and accessing data are three distinct kinds of functionality that a server can make available to Claude in Claude Code. The Model Context Protocol (MCP) gives each kind its own component. Data access belongs to Resources, templates belong to Prompts, and actions belong to Tools. Together these are the three main components of an MCP server.